**Claude Code Q&A: native Windows and Bedrock API keys**

*I'm piecing together some history for a team wiki. As I recall, native Windows support and Bedrock API keys showed up in the same Claude Code release. Have I got that right?*

You have. Both arrived in Claude Code 1.0.51. Native Windows support came with one condition that belongs in your wiki: it requires Git for Windows. The Bedrock change let Claude Code use Bedrock API keys, supplied through an environment variable named `AWS_BEARER_TOKEN_BEDROCK`. An accurate wiki line would say that 1.0.51 added native Windows, with Git for Windows as a requirement, and added Bedrock API keys by way of `AWS_BEARER_TOKEN_BEDROCK`.